Labels such as `team` and `cost-center` already sit on the Google Cloud KMS key that a hotel booking company wants Anthropic to use for its concierge assistant's data. The engineer fears that changing the key will wipe them.

Customer-managed encryption keys (CMEK) for Claude work with an existing key once it carries Anthropic's organization label. This command adds that label and keeps the existing ones:

```bash
gcloud kms keys update <your-key-name> \
  --project=<your-project-id> \
  --location=<region> \
  --keyring=<your-keyring-name> \
  --update-labels=anthropic-org-<ORGANIZATION_UUID>=true
```

`<ORGANIZATION_UUID>` is the Anthropic organization ID in lowercase. The other four values come from the key's full resource name:

```text
projects/<your-project-id>/locations/<region>/keyRings/<your-keyring-name>/cryptoKeys/<your-key-name>
```

Next, he grants Anthropic's service account, `anthropic-cmek-client-us@gcp-anthropic-cmek-clients.iam.gserviceaccount.com`, the roles `roles/cloudkms.cryptoKeyEncrypterDecrypter` and `roles/cloudkms.viewer` on the key itself.